**Q: I just inherited a Zoom Contact Center integration and I'm new to Zoom's SDKs. Is there a recommended routine for keeping on top of versions, so I don't get caught out?**

The Zoom plugin, a partner-built Claude plugin in Anthropic's knowledge-work-plugins repository, gives a three-step policy in the versioning reference of its Contact Center skill:

1. Track the SDK version in runtime telemetry.
2. Maintain a scheduled upgrade cadence.
3. Validate critical flows on every release.

The critical flows it names are launch/init, engagement events, channel open/close, and rejoin on mobile. The policy sits alongside the reference's warning that Zoom enforces SDK minimum versions quarterly and that older SDKs can stop functioning in production even when the code has not changed.